**Questions and answers about the ModelMancer plugin**

*What does the ModelMancer plugin contain?*
Its Claude marketplace listing names a single component, a hook called `register.ts`. That one entry is the whole of the listing's "What's included" list.

*What is ModelMancer for?*
According to its listing, ModelMancer decides which Claude model to use and how much effort to apply. The listing presents this as picking "the right Claude model and effort" for the work at hand.

*Does it apply only to the main task?*
No. The listing extends the choice to "every task and helper agent", so helper agents fall within the plugin's stated scope alongside tasks.

*What is it trying to optimize?*
The listing states the aim as "best quality at the lowest cost". This phrase is the listing's description of the plugin's goal, and it names both quality and cost as the things the model and effort choice is meant to serve.

*Does the plugin learn over time?*
The listing says that ModelMancer works by "learning from your outcomes", where the outcomes are those of the person using it.

*Where is ModelMancer listed?*
Its entry is among the plugins in the Claude marketplace, at https://claude.com/marketplace/plugins/modelmancer. That page shows the one-sentence description, an "Add to Claude" link that opens in a new tab, and the `register.ts` hook as the plugin's only listed component.